**Pull request description: HTTP fallback for the Claude Enterprise sign-out command**

**Summary.** Our admin tool signs a Claude Enterprise member out of every browser and device through the Admin API's beta sign-out endpoint. Some hosts run a Python SDK version that lacks the endpoint, so this change adds a plain HTTP path for them.

**Primary path, unchanged.**

```python
import anthropic

client = anthropic.Anthropic()

user = client.beta.organization.users.sign_out("user_01AbCdEfGhIjKlMnOpQrSt")

print(f"id: {user.id}")
```

The argument is the `id` returned by the member list. The SDK attaches the beta header itself, as does the `ant` CLI in versions that include the endpoint.

**New fallback.** Alongside the Admin API key and the `anthropic-version` header, the tool sends this request with an empty body:

```http
POST https://api.anthropic.com/v1/organizations/users/user_01AbCdEfGhIjKlMnOpQrSt/sign_out
anthropic-beta: admin-user-sign-out-2026-10-08
```

The `anthropic-beta` line is mandatory. Leaving it out produces a 400 whose message names the value.

**Response handling.** Success is a 200 carrying the member's `user` object. The role and the other fields come back unchanged, so the tool doesn't compare them to detect success. Failures use the standard Claude API error response shape, and the existing parser is reused.

**Configuration.** The tool now accepts one key for each organization. A `write:members` key is valid only in the organization it was created in, which means every linked organization's primary owner has to create one for us. Please request these before rollout so that they exist when needed, and ask for `read:members` on the same keys, because operators start from an email address.